# Worked example: blocking cookie import in Claude's built-in browser

Priya is an Owner of a Claude Enterprise organization that has the Compliance API turned on. She wants users to sign in to sites by hand in the built-in browser, the browser inside the Claude desktop app. That browser is separate from users' own browsers, and Claude sees logins from those browsers only if users import them. Cookie import is the feature that brings over cookies and site data from another browser on the computer, so it is the setting she changes.

**The change.** Priya opens **Organization settings > Capabilities** and, under **Built-in browser**, turns off **Import cookies from other browsers**. The control is visible because **Built-in browser** is on; it appears only in that state.

**Ten minutes later.** Tomas, whose desktop app has been running all morning, still sees the import option. This is expected, since a change can take up to an hour to reach a desktop app that's already running.

**Once the change arrives.** Tomas no longer sees any option to import cookies, and the desktop app refuses an import. He can still sign in to sites directly.

**A site is still signed in.** Tomas imported cookies last week, and one site opens with his account. Turning import off doesn't remove earlier imports: those cookies and site data stay until he clears his browsing data or they expire.

**Finding the record.** Priya searches the audit log export and finds no separate event, because changes to this setting don't appear there as their own event. The Compliance API records them under this name:

```
built_in_browser_data_import_enabled
```